**The `Trust this plugin directory?` prompt**

`Trust this plugin directory?` is the question Claude Code asks when you run `claude plugin eval`, its plugin testing command (v2.1.269 or later), against a directory you haven't trusted yet. It appears before anything is loaded from that directory. Inside a git repository, a yes covers more than the plugin folder: it trusts the entire repository, and that trust also applies to interactive sessions.